Marisol maintains a support bot for a furniture retailer, built on Claude Managed Agents. A customer complains that the bot gave a strange answer yesterday. Marisol's own logs kept only the session's identifier, and she wants to see everything that happened in that conversation.

The List Events endpoint, part of the Managed Agents beta API, returns that history. Events are the individual records in a session, such as `user.message`, `agent.message`, `agent.tool_use` and `session.error`. She retrieves them with `GET /v1/sessions/{session_id}/events`, placing the session's identifier in the path. On the Claude API the full URL is:

```
https://api.anthropic.com/v1/sessions/$SESSION_ID/events
```

With no filters, the endpoint returns all event types, sorted chronologically by each event's `processed_at` time. Her request sends the beta header `anthropic-beta: managed-agents-2026-04-01`.